The `with client.beta.sessions.events.stream(session_id) as stream:` block is the outer frame of a Python SDK client that follows a Claude Managed Agents (beta) session. The call that sends your `user.message` sits inside it, so the event stream is already open when the message goes out. Below that call, `for event in stream` reads events and `match event.type` branches on them, here on the creation of a workflow run (an execution of an agent-written multi-agent program).

```python
with client.beta.sessions.events.stream(session_id) as stream:
    client.beta.sessions.events.send(
        session_id,
        events=[
            {
                "type": "user.message",
                "content": [{"type": "text", "text": "Summarize each file in /contracts."}],
            },
        ],
    )
    for event in stream:
        match event.type:
            case "workflow_run.created":
                print(f"Run started: {event.name}")
```